**Explain `inference_geo` on a Claude Managed Agents agent like I've never seen it. Values, default, failure cases?**

`inference_geo` pins the inference geo that the agent's model requests use. In Claude Managed Agents (beta), you set it inside the agent's `model` object, alongside `id`, as in `{"id": "claude-opus-5-6", "inference_geo": "global"}`. Two values are accepted: `"us"` and `"global"`. When the field is unset, the agent has no pin, and each model request follows the workspace's default inference geo as it stands at the time that request is served. Not every model supports the setting, and putting `inference_geo` on a model that lacks support returns a 400 error.